The inventory-planner skill in Anthropic's small-business plugin has a rule for new items. Its 28-day velocity is units sold in the last 28 days divided by 28, and an item with under 28 days of sales history has no reliable figure of that kind. In that case the skill tells Claude to say "not enough history" by SKU, and not to annualize a single week of sales.